Two siblings both work in science. One is a freelance biostatistician paying for Claude Pro, and the other is an agronomist whose seed company provides Claude on a Team plan. Both want Claude to run analysis code and search scientific databases, and they wonder whether their subscriptions qualify.

The feature they want is Claude Science, which is in beta. It is rolling out on five plans: Pro, Max, Ultra, Team, and Enterprise. Both siblings are on that list, but their paths differ.

The biostatistician on Pro can go to claude.ai/science, keeping in mind that the rollout is still under way. The agronomist has an extra step, because on Team and Enterprise plans an Owner or Primary Owner must turn Claude Science on first, in Organization settings > Claude Science.